Amazon Bedrock and Claude Platform on AWS both fall under the same link when they are used in the same AWS account. An organization that wants its approved Anthropic programs to apply on either one links that AWS account to its Anthropic organization, which makes it a linked cloud account: an account it has proved it administers. If Claude Platform on AWS is set up after the linking, a refresh in the Verification Portal verifies the account again and links the new Claude Platform organization.